`anthropic.NewDocumentBlock` is the generic helper that the Anthropic Go SDK provides for sending PDFs and other documents to the Claude API. It accepts any document source type as its argument, and the `MediaType` and `Type` fields are set automatically, so the caller supplies only the source's content.

```go
block := anthropic.NewDocumentBlock(anthropic.Base64PDFSourceParam{Data: b64})
```

Here `b64` holds a base64-encoded PDF. The resulting block goes into a user message built with `anthropic.NewUserMessage`.